**Q: Any way to show users when the agent draws on memory? We render the message stream from the TypeScript Agent SDK in our own interface and would like memory activity to be visible there.**

Version 0.2.105 of the Claude Agent SDK for TypeScript added two things for this purpose. The first is the `system/memory_recall` event. The second is `memory_paths`, a field on the `system/init` message. Both were added so that SDK renderers, meaning applications like yours that display the SDK's messages, can surface memory operations. In practice, read `memory_paths` when you handle `system/init`, and add a case for `system/memory_recall` to the code that processes the stream. You need 0.2.105 or a later release for either one.